A sign-in or a trust prompt answer in Claude Code can fail to reach the `~/.claude.json` file, in which case it lasts only for the running session. You recover by redoing the action in a later session: run `/login` a second time, or respond to the trust prompt when it comes up again. Claude Code signals this situation with the following message on stderr:

```text
Make this change again later: /home/user/.claude.json could not be updated, so it applies to this session only.
```